A charity's volunteer-rostering team is drafting a "do not delete" list for its cluster and needs to know which stored credentials keep its Claude Enterprise connection alive.

For an MCP tunnel deployed on Kubernetes, the list depends on the certificate option chosen at install:

| Option | Secrets to keep |
| --- | --- |
| Setup token | `tunnel-connect`, `mcp-tunnel` |
| Your own CA | `tunnel-connect`, `tunnel-ca`, `mcp-tunnel` |
| Your own server certificate | `tunnel-connect`, `tunnel-tls` |

`tunnel-connect` stays in every case. `tunnel-ca` or `tunnel-tls` stays for as long as `values.yaml` names it. The `mcp-tunnel` Secret holds the key of the certificate authority (CA) that renews the server certificate, which is why the first two options depend on it.

The setup token's Secret, `tunnel-setup`, isn't on the list. A running install doesn't need that token, so it is deleted once setup passes and an Owner revokes the token in claude.ai.